**Decision guide: does this Claude application need compaction, and which kind?**

Compaction on Claude Platform swaps older conversation content for a summary. Three questions settle how it applies to a project.

*Which product runs the conversation?* In Managed Agents, compaction is always on. It compacts the session's conversation history to fit the context window, and there is nothing to opt in to. The Messages API works differently: threshold compaction happens only when the request includes a `compact_20260112` edit in `context_management.edits`, and the default starting point is 150,000 input tokens.

*Does the workload grow long?* Two shapes fit threshold compaction well. One is a multi-turn chat product in which users should be able to stay in a single chat for a long period. The other is a task-oriented prompt that leads to a lot of follow-up work, often tool use, and might exceed the context window.

*Who should choose the moment of the summary?* If the API should handle it, use threshold compaction, which is in beta under the header `compact-2026-01-12`. You set a token threshold on ordinary requests, and the summary is produced in the middle of whichever request reaches it. If your application should pick the moment, use on-demand compaction, which is supported alongside the threshold kind.

As an example, a coding assistant built on the Messages API that makes many tool calls per task, and whose developer prefers automatic timing, would add the `compact_20260112` edit. The same assistant built on Managed Agents already has its session history compacted.